The word "hook" has two meanings in Claude Code. A settings hook is a shell command, an HTTP request, or a prompt that you configure in a settings file, and it runs on an event. A mod's hook is a handler function belonging to a mod, the kind of plugin made of JavaScript or TypeScript event handlers. Both kinds respond to events, but a mod's hooks are functions that run inside Claude Code.